Vm Disk Cleanup is a plugin listed on the Claude marketplace, at claude.com/marketplace/plugins/vm-disk-cleanup. Its listing describes it as a way to "Prevent and recover from disk-full errors in Cowork session VMs and Claude Code environments." The plugin therefore has two stated jobs, avoiding a full disk before it happens and recovering once the error has occurred, and two stated targets, the virtual machines (VMs) used for Cowork sessions and environments running Claude Code.